**What can I reach for Claude Tag in the Python SDK?**

*A teammate mentioned that Claude Tag resources are available through the Anthropic Python SDK. I've never touched that part of it. What's the attribute path, and what's under it?*

Look under `client.beta.organization.claude_tag`, where `client` is your SDK client. This namespace is in beta and holds these Claude Tag sub-resources:

```python
client.beta.organization.claude_tag.slack_channels
client.beta.organization.claude_tag.slack_workspaces
client.beta.organization.claude_tag.bundles
```

Their endpoints are served under /v1/organizations/claude_tag/, with the sub-resource name as the next segment, as in /v1/organizations/claude_tag/slack_channels. The objects they return are `BetaClaudeTagSlackChannel`, `BetaClaudeTagSlackWorkspace` and `BetaClaudeTagBundle` respectively. All three offer `retrieve`, `update` and `list` methods, while the availability of `create` and `delete` differs among them.